If anything besides a pod's own tunnel client reaches the proxy in a Helm install of a Claude Enterprise MCP tunnel, two things need checking: `networkPolicy.ingress.enabled` should be `true`, and the cluster's network plugin has to enforce NetworkPolicy. Docker Compose installs see the same warning with every request, and there it's normal as long as `peer_addr` matches the `tunnel-client` container's address. In both deployments the proxy words the warning as `connection from a non-loopback address`.